**What should I audit after setting effort for Claude Fable 5.2?**

*We've set `effort` and run evals on Claude Fable 5.2. Our agent setup was built for Claude Fable 5.1. Can we bring it all across untouched?*

Review it first. The second migration step is to read the system prompts, skills, agent files, memory files, notes, and harness text you carry over, then remove or test practices designed for earlier models. In Anthropic's testing, some of them raised cost, caused side effects, or no longer had an effect on Claude Fable 5.2.

Candidates include standing instructions to delegate, a token budget shown in the prompt, harness code that edits earlier turns, "treat that answer as done" lines, instructions to think less, strict style rules, and accumulated cautions. Apply system prompt changes in new conversations only.